Progressive disclosure patterns are the remedy for a `SKILL.md` body that has outgrown 500 lines. `SKILL.md` is the main file of an Agent Skill, and under these patterns its excess content moves into separate files that Claude reads only when a task needs them. A BigQuery Skill, for instance, can keep an overview in `SKILL.md` and point to `reference/finance.md`, `reference/sales.md` and `reference/product.md`. File references should stay one level deep after the split. Each separate file consumes no context tokens until Claude actually reads it.